**Q: This is driving me a little nuts. I created an agent on Claude Managed Agents through the API, got an id back, and now the Console shows nothing. Where did it go?**

A: Check which workspace is selected in the Console. Every Claude Managed Agents object created with an API key lands in the workspace that the key belongs to, and the Console displays only the workspace currently selected. If the two differ, your agent exists but is out of view until you switch. The API reference in Anthropic's launch-your-agent skill gives exactly this as the answer to "I can't see it in the Console", and it has founders note their key's workspace at the moment they create the key.